A correction typed into the Code tab's prompt box in Claude Desktop and sent with Enter lets the action in progress keep going; once that action finishes, Claude picks up the message and changes course ahead of its next step. This is useful when Claude Code, which reads files, edits them, and runs commands as its permission mode allows, needs steering but not halting. When the current action has to end right away, the control to click is the stop button.